**Starting an srt session during a grant or forget**

Half a minute to many minutes is how long `srt-win profile grant` or `srt-win profile forget` can run on a large profile in Anthropic Sandbox Runtime (srt) on Windows (alpha). Sessions and commands launched in that window fail instead of waiting for it to end. One that waits for the lock gives up after about three seconds, while one that queries the grant's status fails immediately. In both cases the error is `profile_operation_in_progress`.